**What sequence is Claude supposed to follow when I invoke the employment-legal matter-workspace skill, and can it change my files without asking?**

The matter-workspace skill, which manages per-client workspaces in the employment-legal plugin of Anthropic's claude-for-legal repository, gives Claude an ordered procedure. Claude is first to read the practice profile at `~/.claude/plugins/config/claude-for-legal/employment-legal/CLAUDE.md` and confirm that its `## Matter workspaces` section is populated. It then dispatches on the first token of `$ARGUMENTS`, meaning the first word typed after the command: `new`, `list`, `switch`, `close` or `none`. In `/employment-legal:matter-workspace switch acme-msa-2026`, that token is `switch`. On your second point, the instruction reads "Show the user what changed and confirm before writing," so Claude is told to get your confirmation before it writes.